A machine learning engineer is about to restructure a support system and finds two test sets in the folder. One scores whether customers got what they needed; the other scores whether the first hand-off went to the right specialist. He needs to pick a main metric.

The support-desk example in anthropics/single-agent-loop-kit has exactly these two, and its answer key says which to use. `evals/golden.jsonl` grades task completion end to end, covering what the agent did and what it told the customer across nineteen tasks, and should be reused as the main metric. `evals/routing_accuracy.jsonl` is the older eval that grades which subagent was picked first. That score stops meaning anything once subagents fold into a single loop, so it cannot measure the restructured system.